Starting from a blank Linux laptop, a volunteer wants to prototype an autonomous shift planner for a food bank. He has no account or tooling yet, and he would like to log in through a browser the way he does with other developer tools.

Claude Managed Agents (beta) on the Claude API has a CLI route that works this way. First he signs up for a Claude Console account at https://platform.claude.com/, or signs in to an existing one. Next he installs the `ant` CLI and signs in:

```bash
curl -fsSL https://platform.claude.com/install/ant.sh | sh
ant auth login
```

The second command opens his browser. On a first sign-in, it asks him to select an organization if he belongs to more than one, and after that a workspace.